Two students, one on Windows and one on Linux, are pairing on a class project that lets Claude report weather alerts. Rust is installed on both laptops, and they wonder whether they need separate setup instructions and where each piece of the project belongs.

One set of instructions covers both. The Rust weather server from the Model Context Protocol (MCP) tutorial is created with the same two commands on macOS, Linux and Windows:

```bash
cargo new weather
cd weather
```

From there they edit two files. Dependencies go in `Cargo.toml`, including `rmcp`, the MCP SDK for Rust. The server code goes in `src/main.rs`, beginning with the imports and constants at the top of the file. Both machines need Rust 1.88 or higher, the minimum version that `rmcp` declares, along with Cargo, which is included when Rust is installed.